Labs in AI/ML, Computer Science, Data Science and Informatics, and Software, Computer and Electrical Engineering were told by Anthropic that promotional pricing had reached capacity for their fields. The notice appeared on the page for the Claude Team plan for scientists, even though computer science and engineering are among the fields whose principal investigators are eligible to apply. Anthropic said that it was still updating the program and invited the affected labs to check back soon.